# The Engineering Plugin in knowledge-work-plugins

Anthropic's GitHub repository anthropics/knowledge-work-plugins contains a software engineering plugin called the engineering plugin. It is primarily designed for Cowork, Anthropic's agentic desktop application, though it also works in Claude Code. The plugin helps with six areas of an engineer's work: standups, code review, architecture decisions, incident response, debugging and technical documentation.

The plugin has two kinds of components. The first kind is the slash command, an explicit workflow that the user invokes by name. There are six commands: `/standup`, `/review`, `/debug`, `/architecture`, `/incident` and `/deploy-checklist`. The second kind is the skill, a body of domain knowledge that Claude uses automatically when it is relevant. The skills also number six: `code-review`, `incident-response`, `system-design`, `tech-debt`, `testing-strategy` and `documentation`. A user therefore types a command to start a particular workflow, while skills come into play on their own when the task calls for them.

None of these components depends on an integration. Every command and every skill works standalone, which means the user supplies the input directly by pasting code, describing the system or uploading files. The plugin's documentation calls the other mode "supercharged": when MCP connectors, the integrations that link the plugin to a team's tools, are added, the same commands and skills can draw on systems such as source control, a project tracker and monitoring tools. An engineer with nothing connected can still run `/review` on a pasted diff, and one with source control connected can have pull requests pulled automatically.